**Q: I'd love to poke at the Claude in Office bootstrap example on my laptop before I involve our real Microsoft tenant. Is there some way to fake the login?**

Yes. The Python reference server in anthropics/financial-services can run locally with a fake token. Install the requirements, set `TENANT_ID` to `dev-tenant`, mint a token with `mint_dev_token.py`, and start the server with `DEV_JWKS_PATH` set.

```bash
pip install -r requirements.txt
export TENANT_ID=dev-tenant
TOKEN=$(python mint_dev_token.py --oid alice --group investment-banking)
DEV_JWKS_PATH=dev_jwks.json python app.py &
```

The values `alice` for `--oid` and `investment-banking` for `--group` are the README's samples. `DEV_JWKS_PATH` makes the server trust a self-issued signing key instead of Microsoft's. With it set, the server refuses to start unless bound to `127.0.0.1`, and the README warns never to set it in a deployed environment.